**Q: A developer says our Amazon Bedrock guardrail blocked her prompt, and we route everything through the Claude apps gateway. How do I see which filter did it?**

Turn on guardrail tracing for that upstream. In `gateway.yaml`, the gateway's configuration file, set `guardrail_trace: true` on the Bedrock upstream. The key defaults to false, and it sits beside the `guardrail` block, not inside it:

```yaml
upstreams:
  - provider: bedrock
    region: us-east-1
    auth: {}
    guardrail:
      id: gr-abc123
      version: "1"
    guardrail_trace: true
```

Restart the gateway, then have the developer send the request again. After that, look in the gateway's audit log for the request's `guardrail.trace` event, which lists the filters that fired. The gateway server needs Claude Code v2.1.314 or later for this setting.